Asking another member to look at Settings > Account is how a Primary Owner on a Claude Team or Enterprise plan verifies what members are shown as their in-house contact for seat and access questions. The Primary Owner's own account page won't reveal it, because that page leaves out the organization's internal help contact.